**Q: CA fingerprint matches the tunnel's page, the route name uses hyphens, and the dates on our self-supplied server cert are fine. Why would a Claude Enterprise MCP tunnel still fail TLS on every call?**

You've eliminated three of the four causes to check when the proxy repeats `tls handshake failed` for each request: an inactive certificate authority (CA), an underscore in the route name, and an expired server certificate. The remaining one applies when you supply your own certificate: it misses a requirement, so Anthropic rejects it. Valid dates don't settle that, because expiry is a separate cause. Check the server certificate against the MCP tunnel certificate requirements, then renew it with a certificate that passes.